# Backlog Triage: Four Chat Features on a Claude Model with Preserved Thinking

A team runs a chat product on the Claude API, using a Claude model with preserved thinking. On such models, altering earlier parts of a conversation invalidates all the later thinking blocks (the pieces of an assistant turn that hold Claude's thinking), and the request can get a 400 error. The engineers reviewed four proposals with that in mind.

**Tone switcher.** Users pick "formal" or "casual" at any point, and the proposal regenerates the system prompt each time. *Verdict: redesign.* A rebuilt system prompt invalidates every subsequent thinking block. Send the new tone instruction as a mid-conversation system message and leave the original prompt alone.

**Fix-my-typo button.** Users correct an old message, and the app resends the conversation with later turns kept. *Verdict: reject as specified.* Editing an earlier message invalidates each thinking block after the edit.

**Per-request tool list.** The app reassembles its tools on every request according to the screen the user has open. *Verdict: reject as specified.* Rebuilding tools midway has the same invalidating effect and the same risk of a 400 error.

**History shrinker.** A background job swaps old turns for a one-paragraph summary. *Verdict: redesign.* In-place summaries also invalidate later thinking blocks. The recommended substitutes for rewriting history are server-side context management and mid-conversation system messages.

The team then recorded one rule for its conversation loop, which applies when migrating to current Claude models generally: history is append-only. Every assistant turn is stored and resent in precisely the form the Claude API returned it, and its thinking blocks are never altered or dropped.